**Onboarding note for a teammate using Claude Code in VS Code**

Welcome aboard. Our older setup notes predate two releases from late May 2026, so here are the corrections.

You may have read that auto mode shows up in the VS Code mode picker only after the bypass-permissions setting is turned on. That requirement ended with Claude Code 2.1.154 (May 28, 2026). Don't enable bypass permissions just to see auto mode listed. That release also added a notice on the new-session screen that explains auto mode the first time it is active, and you can dismiss it.

Auto mode relies on a classifier that evaluates actions. Version 2.1.154 improved how that classifier detects data exfiltration, particularly bulk transfers of repository contents. Keep this in mind if a task involves sending large parts of the repository elsewhere, since that is the pattern the improvement targeted.

If you run Claude Code in the integrated terminal and the text comes out garbled, run this in a session:

```text
/terminal-setup
```

Version 2.1.157 (May 29, 2026) made that command disable GPU acceleration in the integrated terminal to prevent garbled-text rendering. The change covered VS Code, Cursor, and Windsurf, so it helps colleagues on those editors too. Windsurf users should know that 2.1.162 (June 3, 2026) renamed it to Devin Desktop in `/terminal-setup`, following the editor's rebrand.

To confirm that your installation includes these changes, run `claude --version` and compare the number with those above.